**Q: Am I right that `caller` on a browser tool use block in the Claude Messages API tells me whether the model made the call itself?**

Yes. The `caller` field has the type `ToolUseCaller`, and it records which party invoked the tool call. There are two possibilities: the model invoked the tool directly, or a server tool invoked it on the model's behalf.

The field appears on the browser toolset's tool use blocks, which are the objects that represent a call to a browser action. Examples include `BrowserNavigateToolUseBlock` for `navigate`, `BrowserMouseMoveToolUseBlock` for `mouse_move` and `BrowserReadConsoleToolUseBlock` for `read_console`. In each of them `caller` sits beside `type`, `id`, `input`, `name` and `toolset_name`.